The office help channel that Beatriz manages gets the same printer and badge questions again and again. She answers repeats by hand and forwards the rest to whoever owns them.

Automatic triage in Claude Tag has Claude answer, deduplicate, and route requests as they arrive. Triage is a standing role rather than a schedule, so the message contains no time. It starts with "remember for this channel", which saves the instruction to channel memory so that it applies to everyone's threads:

```text
@Claude remember for this channel: when someone tags you on a request, check whether it duplicates something already reported, answer it directly if the answer exists, and otherwise route it to the right owner with a one-line summary.
```

This role acts when someone tags Claude, so Beatriz pairs it with a weekly rollup to sweep untagged posts.